Posting pull request URLs to Slack channels happens automatically, provided it is configured via MCP tools, through the `/commit-push-pr` skill as changed in Claude Code 2.1.20. In that release of Anthropic's agentic coding tool, every user gained access to the `/copy` command, and deleting a task became possible by means of the `TaskUpdate` tool.